A deploy pipeline at a library-catalog assistant includes a gate: ten minutes after release, query the past 90 days of usage and fail if too many requests lack a library's label. The gate either times out or fails.

The labels are user profile IDs, measured with the usage endpoint of the beta Usage and Cost Analytics API on the Claude API or Claude Models on Google Cloud (Anthropic managed). Both timing choices are wrong. Data typically appears within 4 hours and can take up to 24. A long range can time out, and it counts traffic from before the IDs were being sent.

The check belongs in a later job that waits out the delay and queries a short, recent range after the release, such as one day, with `group_by[]=user_profile_id`, `limit=1000`, and no `time_bucket_width`. It pages through everything and compares the `null` row's `requests` with the total.